**Pinning Claude requests to one Google Cloud region**

Single-region data residency and strict compliance mandates are the cases for sending requests to exactly one region. On Claude Models on Google Cloud (Google managed), that is done with a regional endpoint, which works for Claude Sonnet 4.6 and earlier models. Give the SDK client a region name such as `"europe-west1"` or `"us-east5"`. For cURL, fill the region into the host pattern `{region}-aiplatform.googleapis.com`, so `us-east5` produces `us-east5-aiplatform.googleapis.com`.